**Element references and scrolling to them**

After a `read_page` or `find` call in the browser toolset of the Claude platform's beta Messages API, page elements carry references like "ref_7". Such a reference belongs only to the tab that produced it, and navigation or a major re-render makes it stale. To bring the element into view, the reference is wrapped in a target of type `"ref"`:

```json
{
  "target": {
    "type": "ref",
    "ref": "ref_7"
  }
}
```

That object is a `BetaBrowserScrollToInput`, the input for the `scroll_to` action.